A crane-rental company wants the sessions of its dispatch agents reviewed automatically for dangerous actions, and its developer has one afternoon to confirm that this can work on their server. The feature is risk detection in self-hosted Claude Managed Agents, which checks the sessions of selected agents and flags risky ones.

Three server setups rule it out. Risk detection isn't available if you use your own authorization service, on a server set up for several tenants, or on a server set to reject calls with no workspace.

A fourth setup looks fine at first. When `inference.provider` is `gateway`, the **Risk detection** page appears, but every check fails immediately. Seeing the page is therefore no proof that reviews will run, so the developer should read the value of `inference.provider` and compare the server against the other three conditions before depending on the results.